Sofia, an indie game developer, starts long coding sessions with Claude Code at her desk and then has to step away. She wants to keep steering the same session from somewhere other than that terminal window.

Remote Control is the Claude Code feature for this. The `--remote-control` flag, short form `--rc`, starts an interactive session with Remote Control enabled, so she can also control the session from claude.ai or the Claude app:

```bash
claude --rc
```

A name for the session is optional. Sofia passes one after the flag when she wants the session to carry a label she chose:

```bash
claude --remote-control "My Project"
```

The session is still an interactive one in her terminal. Claude.ai and the Claude app become additional places to control it from.